An engineering director at a logistics company has been asked to brief her leadership team on where AI-assisted software development may go next year. She wants a document that makes specific predictions and says what they rest on.

Anthropic's 2026 Agentic Coding Trends Report fits that request. It is a guide published on claude.com, listed as a 25-minute read, and it identifies eight trends that Anthropic predicts will define agentic coding in 2026. Agentic coding here means software work carried out by AI coding agents. The report says its predictions were inspired by Anthropic's own experiences working with customers.

When she cites it, she should present the eight trends as Anthropic's predictions, attribute them to the company, and note that customer experience is the basis Anthropic gives for them.